An IT administrator supports two hundred engineers on Claude Code. A few have turned on an experimental option that may change in any release, and she has been asking in chat for everyone to leave it alone until the team has evaluated it.

Managed settings enforce what the chat message can't. The option is Code Mode, in which Claude writes JavaScript that makes several tool calls in one step. Adding its variable with the value `0` to the organization's managed settings means nobody in the organization can use it:

```json
{
  "env": {
    "CLAUDE_CODE_EXPERIMENTAL_CODE_MODE": "0"
  }
}
```

If a policy already exists, the variable belongs in that policy's `env` block. The control works in one direction only: managed settings can block Code Mode, but they can't turn it on for users.